**Q: Has a pricier Claude model ever scored worse than a cheaper one in Anthropic's own tests? I'd assumed cost and quality always move together.**

It has happened, which is the reason to measure on your own workload. On the 44 DeepResearch Bench II tasks scored for every model, at default effort on the Messages API, Claude Fable 5.2 cost 2.9 times as much as Claude Opus 5.5 and scored 1.9 points lower. Compared with Claude Sonnet 5.5, it cost 4.3 times as much with no measurable gain in score.

The comparison with its predecessor was a tradeoff. Fable 5.2 cost 20% to 61% less than Claude Fable 5.1 at each effort level, and it scored 4.7 to 7.0 points lower.